**Older model versions appearing beside a pinned one**

Bedrock and Vertex users of Claude Code who pin a model version, for instance through `ANTHROPIC_DEFAULT_OPUS_MODEL`, started seeing versions older than their pin in the `/model` list. Claude Code 2.1.345 made that change on December 10, 2026. For people who want to define which models are listed, the setting to use is `modelPicker`.